S3 event notifications are the alerting mechanism for new Safety Cases when a platform offers Enterprise Frontier Safeguards (EFS) to its end customers on Amazon Bedrock. A Safety Case reports possible misuse found by automated review and arrives as a file under `review-cases/` in the bucket. Where Claude Platform instructions describe Safety Case alerts, a Bedrock platform uses these notifications.